**A `200` that Claude Desktop still cannot use**

Captive portals and load balancers can answer with an HTML page under a `200` status, and a server might send an array or nothing at all. Claude Desktop needs a JSON object when it fetches organization configuration from `bootstrapUrl`, so a success status alone isn't enough. Each of those bodies produces a parse error on the bootstrap response. Administrators running a bootstrap server should check that intermediate proxies pass its JSON through without rewriting it.